**Q: I mostly use Claude on my phone, and sometimes Cowork on my laptop. I'm guessing the Haiku 4.5 removal only hit the regular chat window on the web, so my apps still list it, right?**

No, the removal was broader than that. On Oct 29, 2026, Anthropic said it was removing Claude Haiku 4.5 from the model selector, the menu for picking a model, in three places: chat, Claude Cowork, and Claude Design. The change applied to the Free, Pro, and Max plans, and Anthropic stated that it included Claude Desktop and Claude Mobile. If you are on one of those three plans, both your phone app and Cowork were covered.